**I thought Claude Code automatically pulled IntelliJ's lint errors after each edit it makes. Is that how it works?**

Not quite. With the Claude Code JetBrains plugin, Claude can read the IDE's inspection diagnostics, which are the problems the IDE reports in your code, such as lint errors and syntax errors. It gets them by calling a tool named `getDiagnostics`.

The automatic step you have in mind doesn't exist: Claude Code does not request diagnostics from the plugin on its own after an edit. Finishing a change to a file therefore doesn't trigger a fetch of IntelliJ IDEA's inspection results. Claude reads those results when it calls `getDiagnostics`. This diagnostic sharing works the same way in the other supported JetBrains IDEs, such as PyCharm and GoLand.